**Q: Our Prometheus lives in a different pod and scrapes the Claude Code self-hosted runner orchestrator. Can I still lock its health port down with `--health-host 127.0.0.1`?**

Leave the flag unset in that setup. `--health-host 127.0.0.1` serves the orchestrator's `/healthz` and `/metrics` endpoints on loopback only, so every client that reaches the health port over the network stops working, including a Prometheus that scrapes from another pod or host.

Both endpoints answer without credentials and listen on all interfaces by default, so limit access to the health port with your own network controls instead. Anyone who does want the flag should check each client beforehand, starting with Prometheus and Kubernetes probes. Self-hosted environments for Claude Code are a public beta on Team and Enterprise plans.